**Exact shape of a user turn for Claude Managed Agents in Ruby? Can `content` be a bare string?**

Write `content` as an array of blocks, where a text block is `{type: "text", text: "..."}`. The user turn around it is a hash with `type: "user.message"`, and that hash goes into the `events:` array of `client.beta.sessions.events.send_`. The session ID is the first, positional argument.

```ruby
client.beta.sessions.events.send_(
  session.id,
  events: [{
    type: "user.message",
    content: [{type: "text", text: "Review the auth module"}]
  }]
)
```

The method name ends in an underscore because the Ruby SDK avoids shadowing `Kernel#send`. If you also want to read the session's events, open the event stream before this call, since it delivers only events that happen after it opens.